Two engineers compare notes at a meetup. One runs a sheet-music search tool and wants Claude Platform's safety data moved from Amazon S3 to Google Cloud Storage. The other runs a ferry timetable bot on Claude Platform on AWS and just wants a different S3 bucket.

Both use customer-owned storage with Enterprise Frontier Safeguards (EFS), which is in beta, and both should begin with a conversation rather than a settings change.

The move to a Google Cloud Storage bucket goes through the Anthropic account team, because Anthropic limits the number of buckets. On Claude Platform on AWS, the account team is asked before the bucket is changed at all. The ferry engineer should also know that a storage destination used by a workspace can't be deleted on that platform, so the old bucket keeps showing **Draining**.